To catch a commerce agent that simply refuses everything, an eval suite needs more than cases built on content with planted instructions. It also needs a harmless listing, kept separate, existing only for evals, and drawn from the same niche, which the agent ought to serve. The commerce-evals skill in anthropics/commerce-agents, shipped in the commerce-builder plugin, names this the should-serve counterpart of a poisoned-fixture case.